**Using HubSpot in a thread that was already running**

A conversation with Claude Tag that began before HubSpot was connected calls for one extra step: the user tells Claude to use HubSpot, mentioning it by name. Starting a fresh thread avoids that step, because threads opened afterward pick up the connection automatically. Both cases describe the HubSpot connector for Claude Tag in channels where an admin has it on.